**Admin check and link limit for cloud accounts in the Verification Portal**

The Verification Portal, where Anthropic takes applications for the Cyber Verification Program (CVP), prompts anyone applying with a cloud account to link their cloud service provider account. The link is made with a CLI command, and its purpose is to verify that the applicant is an admin. An applicant can link up to 10 GCP projects or AWS accounts.